# The Northwind Media sample policy in the Claude content moderation recipe

Content moderation means checking content against a written policy before it goes out and then publishing it, rejecting it, or sending it to a human reviewer. Anthropic's claude-cookbooks GitHub repository has a recipe on this subject, "Content policy enforcement with Claude", whose stated aim is to "Turn a written content policy into rules a program can enforce."

A recipe of that kind needs a policy to work on. For user-generated content (UGC), meaning material such as comments, forum posts and product reviews, it supplies one at `capabilities/content_moderation/data/ugc/policies.md`. The file is titled "Community Content Policy — Northwind Media" and is written in plain English. Northwind Media is a sample company, and the document is example data. It is neither a real company's policy nor one of Anthropic's.

The policy consists of six numbered clauses grouped under four headings, and every clause ends in one of two actions, removal or a flag for review:

- **Conduct** covers personal attacks (1.1, removed) and profanity (1.2).
- **Privacy** covers content that exposes anyone's addresses, phone numbers, emails or account numbers (2.1, removed).
- **Spam and promotion** covers primarily promotional content (3.1, removed) and links (3.2).
- **Reviews** covers product reviews showing signs of an undisclosed paid or incentivized origin (4.1, flagged).

Clauses 1.2 and 3.2 cannot be decided from the words of a submission alone. The profanity rule depends on where the content appears: it is removed in news comments, while in forums it goes to a moderator as a flagged item. The link rule depends on who is posting, since it applies to links from new accounts, which are flagged for review before publication.